**Conversation history and deletion on Claude Team and Enterprise plans**

Data that a person sends to Claude on a Team or Enterprise plan is kept in two places, and questions about deletion are easier to answer once the two are held apart.

The first place is the product itself. While someone uses a Team or Enterprise plan, their prompts and conversations are maintained in the product. The purpose is practical: keeping them is what lets the user see their conversation history, meaning the record of earlier chats shown in the product. A user who no longer wants a chat in that record can delete it, and the chat is then removed from the visible history.

The second place is Anthropic's backend systems. Anthropic also retains data from Team and Enterprise plans there, apart from the history that appears on screen. The terms of that retention are described separately in the Anthropic Privacy Center. Deleting a chat is therefore best understood as control over the visible history, and the separate retention terms are where to look for how backend data is kept.

These statements come from the Privacy Center guidance on deleting data sent via Team and Enterprise plans. That guidance is written for Anthropic's commercial products, a group that includes Claude for Work and the Anthropic API. Deleting data sent through the API has its own further guidance in the Privacy Center.